**`--settings`, `CLAUDE_CODE_AUTO_CONNECT_IDE` and `CLAUDE_CODE_SHELL_PREFIX` in Claude Code**

The `--settings` flag, added in Claude Code 1.0.61 on July 25, 2025, loaded settings from a JSON file. `CLAUDE_CODE_AUTO_CONNECT_IDE=false`, from the same release, disabled IDE auto-connection. `CLAUDE_CODE_SHELL_PREFIX`, the third addition, wrapped shell commands run by Claude Code, covering both those from Claude and those provided by the user.

```bash
CLAUDE_CODE_AUTO_CONNECT_IDE=false
```